**Deployments endpoints (Claude API beta)**

The Deployments endpoints in the Claude API beta include calls to create, list, get, update and archive deployments. The collection path `/v1/deployments` handles creation and listing. A specific deployment is addressed by its `{deployment_id}`, with updates sent as `POST` and archiving sent to an `/archive` subpath.

```
POST /v1/deployments                           Create Deployment
GET  /v1/deployments                           List Deployments
GET  /v1/deployments/{deployment_id}           Get Deployment
POST /v1/deployments/{deployment_id}           Update Deployment
POST /v1/deployments/{deployment_id}/archive   Archive Deployment
```